**Avoiding a Zoom join after a React component unmounts**

A React component can unmount while it is still fetching a token or importing a module. The Zoom plugin for Claude's example for the Zoom Video SDK UI Toolkit handles this with a variable that starts as `true` and is checked before joining:

```typescript
let mounted = true;
// after the awaited fetch and imports:
if (!mounted || !containerRef.current) return;
```

When the `useEffect` cleanup function runs, it flips `mounted` to `false`. If the toolkit and container refs are both set, it then calls `closeSession` with the container, followed by `destroy()`.